**Server-managed `sshHostAllowlist` and other accounts in Claude Desktop**

`sshHostAllowlist` lists the hosts that Claude Desktop permits for SSH sessions. When an organization sets it in server-managed settings, the list reaches Desktop only while the user is signed in to that organization. If the user signs in to another organization or to a personal account, Desktop doesn't get the list. To keep the restriction in force, administrators also set the key on the computer, in Claude Code's MDM policy or managed settings file.